**A one-line pull request at a craft-brewing startup**

The change is titled "make recipe scaling smarter." It adds a single field to the Claude API request that converts a five-gallon recipe to a commercial batch, and its author marks the work as complete.

The field is `thinking`, and it is the right place to begin configuring thinking. It is one part of the configuration, though. The rules also include display defaults and the limits that apply with thinking, along with what each model does with each value of the field.

The reviewer asks for three additions to the pull request description: how the app's model handles the chosen `thinking` value, what the display default is and whether the recipe screen was built with it in mind, and which limits apply to this request now that thinking is on. The merge waits until those are looked up.